**Finding each part of a search-backed answer from Claude**

When Claude searches the internet with the Claude API's web search tool, each kind of information comes back in its own type of block. Claude's account of what it is doing arrives in text blocks. The query it ran is in a `ServerToolUseBlock`. The results are held by a `WebSearchToolResultBlock`, while a single result with its title and URL is a `WebSearchResultBlock`. Passages that back up Claude's statements are delivered as citation blocks.